**The four framework principles in StockPilot's CLAUDE.md**

StockPilot's CLAUDE.md, the instruction file for Claude Code in Workshop W5 of Code with Claude 2026, names four framework principles: compute-over-context, typed-contract, policy-as-skill and scope. They belong to the explanation that Claude Code is told to give before editing the workshop's inventory agent. That short paragraph covers what is wrong with the current state, what the change does, and which of the four principles the change maps to.